**Q: I've just stood up a Claude apps gateway for our Claude Code users. How do I know sign-in works before I send the URL around? I'm testing from Windows, if that matters.**

Run three checks in order. Together they confirm the Claude apps gateway can authenticate a real user:

1. Fetch the discovery document at `/.well-known/oauth-authorization-server`.
2. Request a device authorization with a POST to `/oauth/device_authorization`.
3. Open the returned `verification_uri_complete` in a browser, confirm the code, and finish signing in at your identity provider.

Windows does matter. In Windows PowerShell, bare `curl` is an alias for `Invoke-WebRequest`, which rejects the flags these checks use, so call `curl.exe` instead:

```powershell
curl.exe -s https://claude-gateway.internal.example.com/.well-known/oauth-authorization-server | jq
curl.exe -s -X POST https://claude-gateway.internal.example.com/oauth/device_authorization | jq
```

The first check that fails tells you where the problem is.